Finding a survey form, previewing it, making a new one, changing it, sharing it and reading its responses are separate jobs, and Jotform's plugin for Claude gives each its own name. They map to `find-surveys`, `show-survey`, `create-survey`, `edit-survey`, `share-survey` and `survey-results`. All six are included in the plugin called Survey Builder.